**How to close out a template with the 3-statement-model skill**

These steps follow the 3-statement-model skill in Anthropic's financial-services repository, which fills in templates linking an income statement (IS), balance sheet (BS) and cash flow statement (CF). They assume each sheet has already passed its own validation.

1. Run the four cross-statement checks and expect zero from each: Assets − Liabilities − Equity; CF Ending Cash − BS Cash; IS Net Income − CF Starting Net Income; and Prior RE + NI − Dividends − BS Ending RE, where RE is retained earnings and NI is net income. Adjust the last check for stock-based compensation (SBC) or other items where needed.
2. Inspect the formulas. COGS, S&M, G&A, R&D and SBC must be driven by percent of revenue, with nothing hardcoded. Formulas must be consistent from one projection year to the next, and no cell may show #REF!, #DIV/0! or #VALUE!.
3. Read the master check, which rolls up the status of every check section. It displays "✓ ALL CHECKS PASS" when all sections pass and "✗ ERRORS DETECTED - REVIEW BELOW" when any one fails.
4. If errors appear, scroll to the sections highlighted in red and work out which check category failed. Investigate on the tab that holds the underlying figures, fix the issue there, and go back to the Checks tab to confirm it is resolved.
5. Finish with the final review. Toggle through every scenario, if the template has scenarios, and confirm the checks pass in each. Resolve or document every #REF!, #DIV/0!, #VALUE! and #NAME? error. Search for placeholder values to confirm that all input cells are filled, verify that units agree across tabs, and save a clean version before making further changes.